A QA engineer maintains an agent that clicks through a desktop drawing app to test its menus. After he moves it to Claude Opus 5.5 on the Claude API, the request is refused with a 400: `'claude-opus-5-5' does not support tool types: computer_20251124.` The message continues with `Did you mean one of` and lists the accepted types.

His `tools` array still declares the computer tool as type `computer_20251124`, which Claude Opus 5.5 rejects on the Claude API. The entry to send in its place is:

```
{type: "computer_toolset_20260801"}
```

That declaration goes out with no beta header, no `name` and no display size, so he removes those as well. Claude Opus 5.6 and Claude Sonnet 5.6 reject `computer_20251124` too, and for those two models the 400 also applies on Amazon Bedrock.